Will a 600k-word manuscript collection fit in 1M tokens? It depends on the model's tokenizer. Older Claude models pack about 750k words into that many tokens, so it would be under the estimate for them. Newer ones hold roughly 555k words (around 2.5M Unicode characters), so it would be over. The lower figure applies to the current Claude tokenizer, the one introduced with Claude Opus 4.7.